**Q: I assumed the `Stop` hook in the Claude Agent SDK was the way to block a tool call I don't like. Is that right?**

No. The name describes when the hook fires. In the Claude Agent SDK, `Stop` is a hook (a callback at a specific point in the agent loop) that fires when the agent finishes. It is commonly used to validate the result or to save session state once the work is done.

Blocking a tool call is the job of `PreToolUse`, which fires before a tool executes. When that hook rejects a call, the tool doesn't run and Claude gets the rejection message. Use `PreToolUse` to guard individual actions and `Stop` for end-of-run checks. Both events work in the Python and TypeScript SDKs.